A daily breakdown of Claude API usage per model needs two things from the legacy Usage and Cost API: one-day buckets and grouping on the model dimension. This cURL request does both for a Claude Console organization:

```bash
curl "https://api.anthropic.com/v1/organizations/usage_report/messages?\
starting_at=2025-01-01T00:00:00Z&\
ending_at=2025-01-08T00:00:00Z&\
group_by[]=model&\
bucket_width=1d" \
  -H "anthropic-version: 2026-10-21" \
  -H "x-api-key: $ANTHROPIC_ADMIN_KEY"
```

Grouping is controlled by `group_by[]`. For a second dimension, repeat it: `group_by[]=inference_geo&group_by[]=model` splits usage by data residency as well as by model.